The Python SDK method `client.beta.organization.claude_tag.bundles.credentials.list` takes a Claude Tag Bundle's `capp_` ID and returns that Bundle's credentials, which helps with audits and with finding an ID. Results form a paginated list, newest first, and looping over them fetches more pages automatically. Credentials that people added outside the API, such as in claude.ai, appear too. The method belongs to the Claude Tag API, in beta for Claude Enterprise organizations only.

```python
client = anthropic.Anthropic()

credentials = client.beta.organization.claude_tag.bundles.credentials.list(
    "capp_011CZkZjLP1cWxj5EtMmdgbq"
)

for credential in credentials:
    print(credential.id, credential.display_name)
```